A systems engineer named Tomasz is drawing a diagram for his logistics company's Claude Desktop rollout. He knows that staff will sign in through Anthropic and that the company has its own inference provider, the service that answers model requests. He can't tell which arrow carries the prompts.

In a Claude Desktop 3P deployment managed with the Enterprise Admin Console, Tomasz draws two connections from each device. On the first, the user signs in to Claude Desktop with a work account, and the app downloads the settings that apply to that user from the console, which Anthropic hosts. On the second, the app sends every model request to the company's inference provider, which returns the responses. Prompts, responses, and files go to that provider. Anthropic holds the company's user list and the settings that administrators save in the console.